Replacing the author on agent commits with something like `Build Agent` and `build-agent@example.com` takes two values on a self-hosted Claude Managed Agents server, and both are given together. With neither configured, commits carry the name `Claude` and the address `noreply@anthropic.com`. The name goes in `git.commit_author_name` and the address in `git.commit_author_email`, whose environment variables are `CMA_GIT__COMMIT_AUTHOR_NAME` and `CMA_GIT__COMMIT_AUTHOR_EMAIL`.